Anthropic's sales team, reachable at https://www.anthropic.com/contact-sales, handles questions about branding compliance for Claude Managed Agents (beta). Branding compliance here means following the partner guidelines, which list allowed names such as "Claude Agent", disallowed names such as "Claude Code Agent", and the expectation that a product keeps its own branding and does not appear to be an Anthropic product.